"Hand off a whole task" is the title of one step in Claude Academy's "claude-for-work" collection, located at academy.claude.com/collections/claude-for-work. Its instruction to the learner reads "Try it on something real. Pick one:", so the learner selects one of the options offered and tries handing off a complete task on something real.